**Decision guide: choosing the form and the home of a Claude Code gate**

A hook is a script that Claude Code runs before Claude acts, and it can allow, ask or block. Work through these questions for each approval you want to enforce.

**Who approves?** If it is the person running the session, use ask, which holds the action until they confirm. If it is another person, such as a release manager, have the hook check for that person's recorded approval and block while none exists.

**May an engineer turn it off?** If yes, commit it as a team hook in the project's `.claude/settings.json`. An engineer can disable it, for example with `disableAllHooks` in local settings. If no, put it in managed settings, owned by the platform or IT admin. An engineer's own settings can't switch off a managed gate, although the script's own limits and the delivery method's limits remain.

**How do managed settings reach machines?** The platform team deploys them through mobile device management (MDM) or the admin console. A value set there can't be overridden by an engineer's settings files, project files or `--settings` values.

**Does a managed list have to stay closed?** Lists need extra care, because Claude Code normally adds an engineer's own entries to a managed list. Separate keys must be set to keep those entries from widening the managed permission rules, network domains, readable paths and MCP server list.

**Do you want a record of decisions?** Export OpenTelemetry events, after which Claude Code can log allow and block decisions with a timestamp. Older builds leave no record when a managed hook refuses a direct tool call.